Finding system vulnerabilities and defending against them was an area of heavy investment for KPMG in November 2026, pursued together with partners like Anthropic, KPMG US Vice Chair Todd Lohr said at the time. For defense, the firm relied on cyber AI more broadly. For the identification step, Lohr named the model KPMG was using: Claude Mythos.